Organizations that already hold an Anthropic commitment can put it toward a code review platform sold in the Claude Marketplace. That platform is CodeRabbit, which is powered by Claude and built for software engineering teams. The Claude Marketplace listing for CodeRabbit directs a buyer to contact the team in order to work out the right path for the organization.